An Anthropic credential meant to prove capability with Claude is earned through training that Anthropic practitioners design and ground in real work. Cohorts are small and bring together peers from different leading organizations. A person has to be nominated to join, and each program keeps a high bar. These are the features Anthropic lists for Claude Frontier Academy.